# Decision guide: asking Claude for structured JSON, and counting the request

Three parameters accepted by the Claude API's beta `POST /v1/messages/count_tokens` endpoint relate to the JSON that Claude produces. The endpoint only counts tokens and creates no Message, so pass it the parameter that your real request uses.

**Does your code need to run a function?** Choose `tools`. Workflows that execute client-side tools and functions define each one with a `name`, a strongly recommended but optional `description`, and an `input_schema`.

**Do you want a particular JSON structure from the model?** Tools serve here as well, since their use extends beyond executing functions to any case where output of a given JSON structure is wanted. The structure appears as the `input` of a `tool_use` content block, and `input_schema` describes its shape.

**Do you want to set the output format of Claude's responses?** Choose `output_config.format`, the structured outputs setting, which takes a `type` of `"json_schema"` and the schema itself:

```json
{
  "output_config": {
    "format": {
      "type": "json_schema",
      "schema": {
        "type": "object",
        "properties": {"ticker": {"type": "string"}},
        "required": ["ticker"]
      }
    }
  }
}
```

**Does existing code send `output_format`?** Migrate it. This top-level parameter also specifies an output schema, but it is deprecated, a future release will remove it, and `output_config.format` is its replacement.

**What will the count show?** The endpoint answers with a `BetaMessageTokensCount` object. Its `input_tokens` value is the total across the message list, the system prompt and the tools, so tool definitions in the request are part of that number.